By the time a successful create response for a seeded Claude Managed Agents session arrives, the seed events are already checked and stored, in the order the caller listed them, each under an ID chosen by the server. The content of an event must satisfy the same rules as on the send-events endpoint. This is how `initial_events` works: it matches sending those events right after the session is created.